The maintainers of a desktop coding tool worry that another program could pose as their MCP client on the same local port. They cannot rely on the checks that iOS and Android provide, but their users already sign in to an account with them.

Model Context Protocol proposal SEP-991 (created 2025-07-07, Final, kept as a historical record; the current specification is authoritative) describes an option for clients using Client ID Metadata Documents, where `client_id` is an HTTPS URL to JSON metadata. Without platform-specific attestations, the developer can host a server-side component that signs short-lived JWTs, used together with JWKS. The component could attest to the client's identity by other means, such as the client's standard login flow.

This raises the cost of localhost impersonation. Short-lived JWTs reduce the risk of credential compromise and replay without eliminating it, because an attacker could still proxy requests to the legitimate client's signing endpoint.